**When a member ends up with no managed settings**

A member of a Claude Enterprise organization can end up with no Claude Code managed settings at all, even though organization settings exist. It happens when the member is in no listed RBAC Group and the organization has no default settings. Where a default is set, such a member gets the default and not the organization settings. This is how settings are assigned once the beta endpoint Update Claude Code Managed Settings Configuration has switched the organization to `rbac_groups` mode.